Overnight, an agent on Claude Opus 4.7 rewrites a hospital-cafeteria ordering system's legacy reports as tested modules. Runs last several hours and the team allows millions of tokens. The developer has tried the `high` and `max` effort levels and wants a setting between the two.

That setting is `xhigh`. Anthropic added this effort level on Claude Opus 4.7 on April 16, 2026, and placed it above `high` and below `max`. It is tuned for long-running agentic and coding tasks, meaning those over 30 minutes, with token budgets in the millions. The overnight rewrite meets both descriptions.

Using it takes no beta header; the developer selects `xhigh` as the effort level on Claude Opus 4.7 requests. The system's quick menu-lookup calls finish in seconds and fall outside the workload `xhigh` was tuned for.